To find out what a browser action must do, a driver author for the Anthropic TypeScript SDK's beta browser toolset reads the doc comment on the action's input type, which serves as its contract. The action becomes a protected async method taking a `BetaToolsetCallContext` and the model's input. A sample driver answers a click with no value, a screenshot with `{ data }` holding a base64 PNG, and a navigation with `{ url, status, title }`. The input types follow the pattern `BetaBrowser<Member>Input`.

```ts
protected override async left_click(ctx: BetaToolsetCallContext, input: Beta.BetaBrowserLeftClickInput) {
  await this.backend.click(input.target, input.tab_id);
}

protected override async screenshot(ctx: BetaToolsetCallContext, input: Beta.BetaBrowserScreenshotInput) {
  return { data: await this.backend.pngBase64(input.tab_id) };
}
```